A chief medical officer looks at usage charts from an AI trial and says they tell her nothing about whether the science improved or whether staff like the tool. Two of the five pilot metric dimensions in Anthropic's "Enterprise AI Transformation Guide for Life Sciences" cover those gaps. Scientific and regulatory impact tracks outcomes that matter, such as faster discovery timelines, improved trial recruitment and retention, earlier safety-signal detection and higher-quality submissions. Satisfaction scores capture the user experience through Net Promoter Scores, task difficulty ratings and willingness to recommend the tool. The guide advises settling such metrics before a pilot launches, in a form that stakeholders understand and accept, alongside measures of adoption, efficiency and quality.